# Copyright License and Patent License Compared: Claude for Financial Advisors CLA

Anthropic's Individual Contributor License Agreement (CLA), v2.2, for the Claude for Financial Advisors project contains two grants from the Contributor. A "Contribution" is an original work intentionally submitted to Anthropic for its products, and the "Work" means the products Anthropic owns or manages.

| | Section 2: copyright | Section 3: patent |
| :-- | :-- | :-- |
| Granted to | Anthropic and recipients of software it distributes | The same parties |
| Shared terms | Perpetual, worldwide, non-exclusive, no-charge, royalty-free | The same terms |
| Revocability | Irrevocable | Irrevocable, except as stated in Section 3 |
| Acts licensed | Reproduce, prepare derivative works of, publicly display, publicly perform, sublicense, distribute | Make, have made, use, offer to sell, sell, import, otherwise transfer |
| Applied to | The Contributions and such derivative works | The Work |

The patent grant carries a scope limit. It covers only patent claims that the Contributor can license and that are necessarily infringed, either by the Contribution alone or by its combination with the Work to which it was submitted.

Section 3 also holds the exception to irrevocability. If any entity institutes patent litigation against the Contributor or any other entity, alleging that the Contribution or the Work constitutes direct or contributory patent infringement, then the patent licenses granted to that entity under the agreement for that Contribution or Work terminate. A cross-claim or counterclaim in a lawsuit counts as such litigation, and termination takes effect as of the date of filing.

Both grants are licenses. Beyond what is licensed to Anthropic and its software recipients, all right, title, and interest in the Contributions stays reserved to the Contributor.